The ib-check-deck skill's IB Terminology Reference (pitch-agent plugin, Anthropic's anthropics/financial-services repository) warns against two kinds of unsupported wording in investment banking (IB) materials. The first is superlatives without evidence: it notes that "best-in-class" requires supporting data. The second is vague quantifiers such as "some", "many" and "several", which it says to replace with specific numbers.